**Zoom Phone call handling in the Zoom Plugin: endpoints, targets and subsettings**

The Zoom Plugin is a partner-built Claude plugin for planning, building and debugging Zoom integrations, and it lives in the anthropics/knowledge-work-plugins repository on GitHub. Its phone skill carries a reference file named `call-handling-patterns.md`, which describes patterns for working with the Zoom Phone call handling API.

Three endpoints make up the family that the file describes:

```
POST  /phone/extension/{extensionId}/call_handling/settings/{settingType}
PATCH /phone/extension/{extensionId}/call_handling/settings/{settingType}
GET   /phone/extension/{extensionId}/call_handling/settings
```

All three paths begin by identifying an extension through the `{extensionId}` placeholder. They differ at the end: `POST` and `PATCH` finish with a `{settingType}` segment, while the `GET` path stops at `settings` and takes no setting type.

An extension target is the kind of thing whose call handling is being read or changed. The reference names three supported kinds, which are users, auto receptionists and call queues.

Call handling configuration is divided into smaller parts that the file calls subsettings. It lists four as common:

- `custom_hours`
- `holiday`
- `call_handling`
- `call_forwarding`

Only the last of these carries a qualifier. The file marks `call_forwarding` as user-focused, which ties it to the first of the three target kinds, and it attaches no such note to `custom_hours`, `holiday` or `call_handling`. The name `call_handling` appears in two roles, once as a segment in every endpoint path and once as a subsetting in its own right.